The `anthropic-beta` header must carry the value `admin-ip-allowlist-2026-10-22` on every request to the Claude Admin API's IP allowlist endpoints, reads and writes alike:

```
anthropic-beta: admin-ip-allowlist-2026-10-22
```

The `anthropic-version` header is required on these requests too. Callers who use the Anthropic SDK or the `ant` CLI don't set the beta header themselves, since both tools send it automatically.